# Decision guide: who runs the tool loop?

An agent built with Claude tools depends on a loop in which Claude requests a tool, code runs it and the result goes back. The options differ in how much of that work is delegated.

**Run the loop by hand.** The developer writes a `while` loop, checks `stop_reason`, and returns `tool_result` blocks to Claude. With several tools, a switch statement dispatches on the tool name, and every new tool costs one entry in the `tools` array plus one new case. The drawbacks are volume and repetition: even two simple lookups take a lot of code, and handwriting a JSON schema for each function feels like writing the code twice.

**Delegate the loop to the tool runner.** This SDK feature ships in beta for TypeScript, Python, Ruby, C#, Go, Java and PHP. Each tool is defined once and the runner manages the full tool use and tool result cycle. Three pieces of code disappear: the `while` loop, the stop reason switch, and the manual pushing of tool results into `messages`. Nothing obliges a team to adopt it, and a hand-written loop remains a valid choice.

**Delegate the whole agent.** Managed agents sit at the far end of the spectrum, where the entire agent is handed to Anthropic.

| Approach | What is delegated |
|---|---|
| Manual loop | Nothing; the developer writes the loop |
| Tool runner (beta) | The loop, to the SDK |
| Managed agents | The whole agent, to Anthropic |

A developer tired of loop boilerplate is looking for the tool runner. One who wants Anthropic to take on the agent as a whole is looking for managed agents.